When medical records are fragmented and written in more than one language, a user may want them summarised in a single preferred language and arranged on a timeline. A plugin in the Claude marketplace says in its listing that it does this work: parsing files in multiple languages, summarising them in the user's chosen language, building timelines, and converting the fragments into AI-readable context. That plugin is Health Data Avatar (HDA).